If you are following a Claude Code session from a phone or browser and then split the conversation into a copy at the terminal, the device does not lose its link. It moves along with you, and the new messages it shows come from the copy you are now working in. The link in question is the Remote Control connection, and the command that carries it into the new branch is `/branch`.